**Claude Sonnet 5 token prices? Any cheaper route for bulk jobs?**

The base rates for Claude Sonnet 5 are $2 per million input tokens and $10 per million output tokens, often written as $2 / $10 per MTok, where MTok means one million tokens. For bulk work, use the Batch API, which takes 50% off both sides of the bill. That brings Claude Sonnet 5 to $1 per million input tokens and $5 per million output tokens. As a worked case, a job that consumes 10 million input tokens and generates 2 million output tokens costs $40 at base rates and $20 when sent as Batch API requests.